**Creating new content versus analyzing existing content**

One way to sort AI systems is to ask whether a system produces something new or only examines material that is already there. Some types of AI are limited to that second activity, analysis. The kind that can create new content is called generative AI. Being able to state this difference is one of the learning goals of the Claude Academy lesson titled "Generative AI fundamentals."